Staying on one release while putting a database backup back in place is supported in self-hosted Claude Managed Agents, and no version change is needed. Client writes made since the backup started are lost just as they would be in a rollback. When a step tells you to prepare the old release's files or to download outputs while the new release is still running, "old" and "new" each stand for your running release.